**Does data location have any bearing on whether the Claude Tag API lets us manage Bundle credentials? I thought it only depended on plan and scopes.**

It does. The Claude Tag API is in beta and open to Claude Enterprise organizations only, and changes need an Enterprise Admin API key with the `write:claude_tag` scope, but a further restriction exists. Some organizations, called organizations with restricted changes, can't add or update Bundle credentials, the secrets that let Claude call outside services from Slack.

Organizations that store data outside the US are in that group, and they are one example of it, not the full definition. Since rotating a secret is an update, such an organization can't rotate Bundle credentials through the API either.